**One of our regulated units needs a short retention period in Claude Enterprise, but the other teams would like to keep their chats longer. Can each group have its own window?**

No. Retention, the length of time conversation content is kept before deletion, is set once for the whole Claude Enterprise organization. When a regulated function requires a shorter window than everyone else would prefer, that shorter window applies to all members, including teams with no such requirement. Tell the affected teams about the trade-off directly so they know what to expect. They should understand that under a custom window content is deleted automatically, counted from a chat's last message or a project's last update.